**Seeing an explanation instead of reading it**

A nursing student has read three paragraphs about blood flow through the heart and keeps sketching boxes and arrows on scrap paper to follow them. He wants the picture next to the words.

Claude can draw it inside the response. These inline visuals are diagrams, charts and interactive explainers that appear alongside the text. Typing "show me how this works" brings one up, and "chart this data" does the same for numbers.

Plain text in the chat is Claude's default, but Claude answers in whatever form the task calls for. Besides text and inline visuals, a response can be an artifact (a work product opened beside the chat), a file to download, or a card (a ready-made answer for an everyday request). The student asks for the form he actually needs and steers the result from there.